Yusuf wrote an in-house plugin that lists the tools it is allowed to use, and Claude Desktop mounts it by path on his coworkers' machines. Following an update, the plugin's tool list seems to have no effect, and he wants to find the reason.

The explanation may lie in his organization's managed settings. Claude Code 2.1.305 changed plugins that Claude Desktop mounts by path: they no longer keep their `allowed-tools` when the organization's managed settings set `allowManagedPermissionRulesOnly`.

Two conditions define the change. The plugin is one that Claude Desktop mounts by path, and the managed settings include `allowManagedPermissionRulesOnly`. Yusuf checks with his administrator whether that setting is in place. If it is, losing the plugin's `allowed-tools` is the expected behavior from 2.1.305 onward.